A group chat bot for a running club posts a single answer whenever someone mentions it. Its TypeScript handler has no use for the steps in between, where Claude looks up the forecast or adds up weekly mileage.

For this, the TypeScript SDK's beta tool runner fits well. The runner executes tools when Claude calls them and feeds the results back. To obtain the final message, apply `await` to the runner object itself. The two tools below are defined elsewhere with the SDK helpers:

```typescript
const client = new Anthropic();
const runner = client.beta.messages.toolRunner({
  model: "claude-opus-5-6",
  max_tokens: 1024,
  tools: [getWeatherTool, calculateSumTool],
  messages: [{ role: "user", content: "Weather in Leeds? Also, what's 12 + 9 miles?" }]
});

const finalMessage = await runner;
for (const block of finalMessage.content) {
  if (block.type === "text") {
    console.log(block.text);
  }
}
```

The handler then posts the text blocks of `finalMessage` to the chat.